**Approving every change before it lands**

To decide on each edit yourself before it touches your files, have Claude Code present its proposals one by one. Each comes with a diff of the exact modification and buttons for approving or declining it, and live updates track Claude's progress on the request. Unlike Auto or Accept edits, which apply file changes directly, this is how **Manual** permission mode works in the Code tab of the Claude desktop app.